To rely on what a tool returns, a Model Context Protocol (MCP) client would need a definition of a stable result type, an identity for the type that it can pin and compare, and a signal telling compatible schema changes apart from breaking ones. These topics are still being worked out. The MCP Core Primitives Working Group handles them under the name tool result stability.